**Q: I thought a fallback attempt had to reuse every setting from the main request. Can it have its own token limit?**

It can. In the beta Claude Messages API, each entry in the `fallbacks` array (the substitute models tried when the requested model declines for policy reasons) has a `model` plus optional `max_tokens`, `output_config`, `speed` and `thinking` fields for that attempt. An entry's `max_tokens` replaces the request's value. If you leave it out or set it to `null`, the attempt uses the request's `max_tokens`.

```json
{
  "max_tokens": 4096,
  "fallbacks": [
    {"model": "<substitute A>", "max_tokens": 2048},
    {"model": "<substitute B>"}
  ]
}
```

Here substitute A gets 2048 tokens and substitute B gets 4096.